For a podcast show-notes generator built on Claude, an engineer checks whether timestamps are valid, computes a keyword-overlap number, and collects a grader's rating with written reasons. He had been formatting all three by hand in a spreadsheet.

The hillclimb eval report formats them according to each metric's `kind` in `state.json` (schema `hillclimb/v2`), which takes one of three values. With `"binary"`, the result appears as a percentage with its count, n/N. A `"float"` metric appears as mean±sd. The third, `"judge"`, is a float score that carries an `explanation` for each rep, meaning each repeated run of a case.

```json
"metrics": [
  { "id": "timestamps_ok", "kind": "binary" },
  { "id": "overlap", "kind": "float", "scale": 1 },
  { "id": "quality", "kind": "judge" }
]
```

The overlap number runs up to 1, so `scale` is set; float metrics otherwise default to 10.